**Q: I pay for Claude Max at home, and my employer has Claude for Teams. Which credentials does Claude Code want in each case? Do I need a special developer account?**

No special account is needed, because both cases use a claude.ai login. Subscribers to Claude Pro, Max, or Ultra log in to Claude Code with their own claude.ai account, so your Max subscription works with the account you already have. Members of Claude for Teams or Claude for Enterprise log in with the claude.ai account that their team admin invited them to. For work, pick the account that your admin's invitation covers, and for personal use, pick the one that holds your Max subscription.